**Q: I want my app to make new Zoom whiteboards and remove old ones. Which classic OAuth scope covers that, and what exactly comes with it?**

A: The scope is `whiteboard:write`. In the classic OAuth scopes reference of the partner-built Zoom plugin (Anthropic's knowledge-work-plugins repository), it is associated with two APIs: Create a new whiteboard and Delete a whiteboard. Its description is "Update or trash my whiteboard", which does not mention creation, but Create a new whiteboard is on its list. Listing and fetching are separate: List all whiteboards and Get a whiteboard belong to `whiteboard:read` and `whiteboard:read:admin`.